**We run Claude on Google Cloud and on AWS. Will code-based filtering of search results work on both?**

That feature is dynamic filtering, part of the web search tool from `web_search_20260209` onward: Claude writes and runs code that keeps only relevant results. It is available in four places:

* the Claude API
* Claude Platform on AWS
* Claude Models on Google Cloud (Anthropic managed)
* Microsoft Foundry deployments hosted on Anthropic

So Claude Platform on AWS is covered, and on Google Cloud the answer depends on who manages the offering. The Anthropic managed one supports filtering, while the Google managed one has only basic `web_search_20250305`. The model matters as well: use a Claude 4.6 or later model or Claude Mythos Preview.